**Why a replaced Claude Desktop policy can go unreported**

Silence from Claude Desktop is possible even after Claude Code has declined the organization's policy values on a computer. No session message, log warning, or collector event appears as long as the Claude Code managed settings in use already hold each limit that the policy sets. The reason is a comparison within the policy status check on the device, in Claude Desktop 5.1231.0 or later: after a negative answer from Claude Code, Claude Desktop measures the policy against the replacement settings and reports only when a limit is missing.